**Q: How do I decide which qualifications are must-haves and which are just extras?**

The job-post-builder skill in Anthropic's Small Business plugin has a test for this in its Job Post Structure Guide. The guide splits the What We're Looking For section into two lists, Required and Preferred (nice to have). Required should stay tight, because each line acts as a filter on candidates. For every item, ask, "Would we reject a strong candidate who didn't have this?" If the answer is no, move the item to Preferred. That second list holds the things that would make a candidate exceptional but aren't dealbreakers.